An export of trip data in a delivery-fleet assistant got stuck on the vendor's side. The developer had set a ten-minute cap and expected the assistant to abandon the export afterward. Instead, `claude-opus-5-6` pauses for ten minutes, hears that nothing is new, and pauses again.

The cap does something narrower. In async tools on the Claude Messages API, the time limit (the smaller of `timeout_seconds` and `max_wait_seconds`) covers a single `wait` call. After the application answers, Claude is free to call `wait` once more, and the export call remains running.

Giving up on a call that never finishes is a separate step: the application ends that call early. The API measures no timeout and reads a call's state only from the conversation, where `status: "running"` keeps a call open and `completed` or `failed` means it has ended. The deadline for the export belongs in the application's code.